**Which permission lets Claude write in Microsoft Teams**

Starting a new chat, writing in an existing chat and posting to a channel are separate actions for the Claude for Government Microsoft 365 connector, and Claude Desktop offers a write action only when its permission is selected under **Access**. If members want Claude to begin a new Teams chat, the permission to choose is `Chat.Create`. For messages in one of the member's existing chats, it is `ChatMessage.Send`. Posts to a Teams channel come from `ChannelMessage.Send`.